**Planning our upgrade to `anthropic` Python SDK 1.x. Is touching every `httpx` import unavoidable?**

For an application, no. SDK 1.x moved its HTTP layer to `httpx2`, the maintained fork of `httpx`, and you have two routes.

The first is to edit imports so that objects crossing the SDK boundary, such as timeouts, transports and clients, come from `httpx2`.

The second is a single call that redirects `httpx` to `httpx2` and `httpcore` to `httpcore2` for the entire process, leaving nothing else to edit:

```python
import httpx2

httpx2.alias_httpx()
```

Two rules govern the second route. The call must run before anything imports `httpx` or `httpcore`, which puts it at the very top of the entry point. It is also reserved for applications; a library edits its imports instead.